**Deciding whether to take "Tool use with the Messages API"**

Claude Academy (academy.claude.com) offers a course called "Tool use with the Messages API". It takes tool use that already works, makes it reliable, responsive, and cheaper to run, and then adds the tools Anthropic provides. Four questions settle whether it suits you now.

*Does the basic round trip run in your code?* The round trip has three steps: Claude calls a tool you defined, your code runs that tool, and the result returns to Claude. The course assumes these steps work and does not teach them.

*Have you written the tool loop by hand at least once?* If you have not, take Claude Platform 101 first and return to this course afterwards.

*Can you read Python and JSON?* The code in the course uses the Python SDK, and some lessons also show JSON. Being able to read both is enough, because you write no code on the page. You apply each fix to your own tools after the lesson, and trying a technique yourself requires an API key from a Claude Console account.

*Do you have about an hour and a half?* The course runs 1.5 hours across 9 lessons, eight of which are main lessons. It has one graded quiz, and passing that quiz earns the completion badge.

A developer whose application already passes tool results back to Claude, and who now wants fewer failures or a lower input token cost, can start directly. Someone who has never connected a tool to Claude belongs in Claude Platform 101 first.